**The read operation for CRM leads in Zoom Revenue Accelerator is `getCrmLeads`, so the import must be `bulkImportCrmLeads`, right?**

No, the import is `bulkImportLeads`, with no "Crm" in the name. An operation ID is the identifier listed for each endpoint, and the Revenue Accelerator API reference in the Zoom plugin of anthropics/knowledge-work-plugins follows two different naming patterns for CRM data.

The GET operations that read data include "Crm": `getCrmAccounts`, `getCrmContacts`, `getCrmDeals` and `getCrmLeads`. The POST operations that bulk import data leave it out: `bulkImportAccounts`, `bulkImportContacts`, `bulkImportDeals` and `bulkImportLeads`. Each pair shares one path, so `getCrmLeads` and `bulkImportLeads` both belong to `/zra/crm/leads`.